**A pre-launch review for an assistant that edits files**

Four questions are worth asking before Claude gets to change real files. Is the local filesystem, which the tool can access, protected by proper security measures? Does every important file get backed up before an edit is allowed? Are all inputs checked, so that unintended changes are stopped? Does each replacement hit exactly one place, so that nothing else is edited by accident? These questions correspond to security, backup, validation and unique matching, the four responsibilities of any application that offers the Claude API text editor tool, `str_replace_based_edit_tool`.